**Q: As I remember it, when Anthropic launched message batches in October 2024, Bedrock customers already had a batch option but Vertex AI customers had to wait. Correct?**

That's correct. On October 8, 2024, when Anthropic introduced the Message Batches API (its asynchronous, lower-cost way to process large volumes of queries) in public beta on the Anthropic API, it said that customers using Claude in Amazon Bedrock could use batch inference. Support for batch processing for Claude on Google Cloud's Vertex AI was described only as coming soon. Anthropic's later update, dated December 17, 2024, reported that batch predictions had become available in preview on Vertex AI.